**Acceptance spec: Given, When, Then scenarios for a preserved thinking test**

These scenarios prove that a test can detect prefix check failures on the Claude API. A thinking block fails the prefix check when the content before it (`system`, `tools`, earlier messages) changed after Claude produced it. Dropped blocks are reported in the response's `input_transformations` array.

**Background.** Every request goes through your own code to a model with preserved thinking, here `claude-opus-5-6`. Each one carries the beta header `thinking-binding-controls-2026-08-01` and this setting:

```json
{
  "thinking": {
    "type": "adaptive",
    "block_binding": {"prefix_mismatch_behavior": "drop_block"}
  }
}
```

The test fails only on entries whose reason is `prefix_binding_mismatch`.

**Scenario 1: there is thinking to check.** Given a demanding first prompt, such as "How many positive integers below 500 have exactly 6 positive divisors?", when the response arrives, then it contains a `thinking` block. An easy prompt is unsuitable, because adaptive thinking lets Claude skip thinking on it.

**Scenario 2: a deliberate change is caught.** Given two turns sent with no system prompt, when the third request alone adds the `system` prompt "Answer briefly.", then `input_transformations` lists the thinking blocks that sit after the change. If both earlier turns had thinking, the entries are `thinking_dropped` at `messages.1.content.0` and at `messages.3.content.0`, each with reason `prefix_binding_mismatch`. Fewer entries are acceptable, since Claude can skip thinking on a turn.

**Scenario 3: nothing is listed.** Given the change in scenario 2, when the array is empty, then check that the history holds a thinking block at all before drawing any conclusion.

**Scenario 4: the strict setting.** Given the same three turns with `"error"` in place of `"drop_block"`, when the third request is sent, then the API returns the 400 error containing "The block is bound to a different conversation" instead of a response with entries.